A solo founder named Tomás is tired of wiring up a separate integration for every part of his email setup: one for sending, another for contact lists, another for domains. He wants to describe a task in ordinary sentences and have his AI agent reach the right part of the system.

The Resend connector in the Claude marketplace is built for this. It is an MCP server, and according to Resend's listing it gives an AI agent "native access to the full Resend platform through a single integration." The listing also says users can manage all aspects of their email infrastructure using natural language. Tomás adds the one connector, then writes requests in plain English about emails, templates, contacts, broadcasts, automations, domains, API keys, webhooks or logs, all of which the Resend connector covers.